In the middle of a deadline, a caseworker dismissed a message on Claude Desktop's home screen about bringing over his old chats. Now he worries that he lost his chance.

That message is the **Pick up where you left off in Claude for Government Web** banner, which the home screen may show. Its **Start import** button opens the **Import & export** page in **Settings**. After you click **Skip for now** or close it, the banner can come back a few days later, until you run the import or have skipped it a few times. Claude Desktop versions earlier than 2.16120.0 hide the banner permanently after one skip.

He does not need the banner at all. He can start the import from Claude for Government Web, the web app, by opening **Settings**, then **Import & export**, and clicking **Import…** (Claude Desktop 4.29.0 or later).